During a code review, Oleg notices that a colleague's C# project refers to an Anthropic library named after Google Cloud, while the team wiki mentions only one named after Vertex. He drafts a comment saying that the reference must be a typo or another spelling of the same library.

It is neither. `Anthropic.GoogleCloud` is a real package of the Anthropic C# SDK, and it is the Google Cloud provider. `Anthropic.Vertex`, the Vertex AI provider, is a different package. The anthropics/anthropic-sdk-csharp workspace, one repository holding multiple Anthropic C# packages, contains both of them.

Oleg rewrites his comment to ask which of the two providers the project intends to use, and he adds `Anthropic.GoogleCloud` to the wiki as its own item. To review its history, he opens the changelog that `Anthropic.GoogleCloud` maintains; `Anthropic.Vertex` records its release notes and versions in a changelog of its own.